Three recruiting tasks each have their own skill, meaning a named task meant for a certain kind of request, inside one Claude plugin. Sourcing talent for an open position belongs to source-movable-talent. Finding people affected when a senior leader above them left or was replaced belongs to leadership-change-sourcing. Reporting changes on a saved candidate list belongs to keep-a-list-live. The plugin that includes these three skills is Lusha Talent Sourcing, listed in the Claude marketplace on claude.com.